Building something that runs inside the Zoom client starts with the General App type on Zoom Marketplace, with one feature added to it. That feature is called Zoom Apps. The Zoom plugin for Claude, kept in Anthropic's knowledge-work-plugins repository, says in its App Types reference that an in-client app calls for this combination of a General App plus Zoom Apps.